The Hermoso plugin for Claude covers three kinds of advertising work, according to its Claude marketplace listing. A user can research the ads already working in any market, report on their own ad accounts and website analytics, and build and manage their own campaigns on Meta, Google Ads and TikTok. The listing says all of this is done from Claude.